**From the prompt to the setup container on the first host**

A second certificate authority (CA) on the tunnel and a replaced host certificate are the risks of running setup on an added Docker Compose host, so a Claude Enterprise MCP tunnel's setup belongs on the first host. There, in the deployment directory, the pasted setup token travels in an environment variable named `API_TOKEN`:

```bash
(
  printf 'Setup token: '; read -rs API_TOKEN; echo
  export API_TOKEN
  docker compose run --rm -T -e API_TOKEN setup </dev/null
)
```

Look for `init completed successfully` as the final log line. On a research preview tunnel, use this from release 3.0.0 onward.